A platform engineer keeps a wiki table of organization-wide Claude Code switches and asks admins to update it whenever they flip one. The table is usually out of date.

She can build it from the Claude Compliance API instead, which records these toggles as paired activity types. Claude Code data sharing appears as `org_claude_code_data_sharing_enabled` when switched on and `org_claude_code_data_sharing_disabled` when switched off. Claude Code Desktop has its own pair, `org_claude_code_desktop_enabled` and `org_claude_code_desktop_disabled`.

To read them, she calls `GET /v1/compliance/activities` with those names in the `activity_types[]` query parameter. This request returns the occasions on which Claude Code Desktop was disabled:

```http
GET /v1/compliance/activities?activity_types[]=org_claude_code_desktop_disabled
```

Her job should keep fetching pages until `has_more` is `false`, since a short page is not necessarily the last.